**Q: Our staff keep asking whether they should open Chat or Cowork for a given job. Is there a way to stop making them pick?**

Yes. The unified Claude experience merges Chat and Cowork into one Claude experience on web, desktop, and mobile. Once it's on, members no longer choose between chat and Cowork before they start; they simply begin a conversation. In your organization's admin settings, the option is named "Chat and Cowork unified," so that is the label to look for. It is generally available for Claude Enterprise organizations, with the exception of organizations that use zero data retention for Claude Code, the HIPAA-ready configuration, or customer-managed encryption keys, which can't use it yet.